Claude Cowork lets a user set up a recurring task once, after which Claude runs it on a schedule the user chooses. Anthropic's higher education page offers three examples: a weekly digest of papers in one's field, summaries compiled from one's notes, and reminders drafted from a grant calendar. In Anthropic's words, "You set the rules. Cowork follows them."